Katarzyna writes firmware for greenhouse controllers. This week she has a multi-file refactor and, separately, a timing routine where one mistake would leave the vents shut. She uses Claude Opus 4.7 in the Claude app and can't decide how hard to make it work on each.

The effort level, which controls how much thinking Claude applies to a response, should differ for the two jobs. For complex coding and agentic tasks on Opus 4.7 or newer, Extra high (xhigh) is the level to try first, which covers the refactor. For the most difficult, correctness-critical work like the timing routine, she chooses Max and expects longer response times. She sets it by clicking the model name next to the send button, then "Effort." At either level she describes the problem specifically, because clear prompts help Claude use its effort and thinking time effectively.